**`skills` argument without a `version` (Anthropic Terraform provider)**

The `skills` argument lists the skills an agent uses, and a skill listed there with no `version` is used at its latest version. For a skill managed by `anthropic_skill`, "latest" advances with each apply that changes a file, since every such apply publishes a new version. To see which version is newest, read the resource's `latest_version_id`:

```hcl
anthropic_skill.release_notes.latest_version_id
```